**Environments submenu, Cloud heading, and More row**

The environment selector at claude.ai/code lists Claude Code cloud environments in one of two places. The **Environments** submenu holds them when the message box is in the middle of the window; in that layout, find **Default** by typing its name in the search field at the top of the first menu. The **Cloud** heading holds them when the message box is anywhere else, and the **More** row shows the rest of a long list.